An on-call engineer at a travel booking company notices that every failed file lookup against the Claude API gets logged as "bad request." She wants an alert table that distinguishes the named failures that this call can produce.

The lookup uses Get File Metadata, `GET /v1/files/{file_id}`, in the Claude API's beta files group. It has four specific error codes, and all of them come with HTTP status 400:

- `claude_code_key_creator_not_member`
- `cmek_key_disabled`
- `cmek_key_network_blocked`
- `organization_on_hold`

Since the status is identical, the number 400 cannot tell them apart. The code itself appears in the response body at `error.details.error_code`. She adds one row per code to her table. She also keeps a fallback row, because this endpoint, like any Claude API method, can return the API's general HTTP errors as well.